Switching from Claude Opus 4 to Claude Opus 4.1 does not restore service on the Claude API, because both models are gone. Aug 5, 2026 retired `claude-opus-4-1-20250805` (Opus 4.1), after Jun 15, 2026 had retired `claude-opus-4-20250514` (Opus 4) and `claude-sonnet-4-20250514` (Claude Sonnet 4). Claude Platform on AWS, Microsoft Foundry and Anthropic-managed Claude Models on Google Cloud share these dates. Amazon Bedrock and Google-managed Claude Models on Google Cloud do not, as they set their own.